**Silencing the duplicate-credential message on Ruby's standard error**

One line may appear on standard error in a Ruby process that creates a Claude API client without passing a credential:

```text
Anthropic: ANTHROPIC_API_KEY and ANTHROPIC_AUTH_TOKEN are both set. Using ANTHROPIC_API_KEY.
```

It means both variables exist and the key was chosen, leaving `client.auth_token` as `nil`. To make it go away, remove whichever variable isn't needed. The Anthropic Ruby SDK release for API version `2026-10-21` prints it a single time per process, using `Kernel#warn`.